**Attaching a handler to a Claude Code event**

To make code in a mod (an event-handling plugin, Claude Code v2.1.287 or later) run for a given event, you register a handler, which Claude Code terms a hook. You name the event in a call to `on`, one call per hook. That function arrives as the argument to `register`, which your hooks module exports and Claude Code invokes at mod load:

```javascript
export function register(on) {
  on('session.start', async ($, e, next) => {
    return next(e)
  })
}
```